**Q: Surely the previous generation is good enough to give advice? I'd like Claude Fable 5.1 as the advisor for a Claude Mythos 5.2 executor.**

The API rejects that pairing with a 400 `invalid_request_error`. In the advisor tool, which is in beta, the executor is the model doing the main work and the advisor is the model it consults, and the advisor must be at least as capable as the executor.

For a Claude Fable 5.2 or Claude Mythos 5.2 executor, exactly two advisors qualify: Claude Fable 5.2 and Claude Mythos 5.2. Every other model fails, and that includes both Claude Fable 5.1 and Claude Mythos 5.1. Set the `model` in the advisor tool definition to `claude-fable-5-2` or `claude-mythos-5-2`.